An integration test for an online-course gradebook needs a realistic fake of the call Anthropic makes when a Claude agent wants access to the gradebook's MCP server. The developer's first mock includes a client ID and always carries a scope.

For workload authorization grants in Claude Managed Agents (beta, by request), the real call is a form-encoded POST, shown here with line breaks for readability:

```http
POST /token HTTP/1.1
Host: auth.example.com
Content-Type: application/x-www-form-urlencoded

grant_type=urn%3Aietf%3Aparams%3Aoauth%3Agrant-type%3Ajwt-bearer
&assertion=eyJhbGciOiJFUzI1NiIs...
&resource=https%3A%2F%2Fmcp.example.com%2Fmcp
&scope=tickets%3Aread
```

Decoded, `grant_type` is `urn:ietf:params:oauth:grant-type:jwt-bearer`. The grant, a JWT identifying the agent, travels in `assertion`, and no client ID or secret comes with it. `resource` holds the value from the server's protected resource metadata. The `scope` parameter, `tickets:read` above, might be absent, so the test suite needs a case without it.